**What the MCP Inspector verifies about a prompt**

The MCP Inspector shows the messages that an MCP server prompt generates, which lets a developer confirm two things before the prompt is used in a real application. One is that variables are interpolated correctly, for instance that a supplied `doc_id` of outlook.pdf appears in the prompt text. The other is that the message structure matches expectations, such as a single message with the role "user".